**Why a long Claude Haiku 5.5 conversation suddenly costs 5 times more**

A fivefold jump in the price of every token in a request, output as well as input, is what happens when a Claude Haiku 5.5 prompt on the Messages API grows past 100,000 tokens. Caching does not keep a prompt under the line, since tokens read from or written to the cache are counted. The remedy for this long context pricing is compaction: compact the conversation between tasks while it is still under 100,000.